To keep a cron setup tidy, a developer at a bike-rental network points all five city checks at a single progress file. The cities are child organizations using a Claude-based repair-triage tool, and one parent credential covers them, so sharing the file seemed natural. The second city's check stops with exit status `2`.

He is running `axt-verify`, Anthropic's open-source verifier for the Access Transparency transparency log, a beta feature for eligible customers that is read through the Compliance API. Each child organization has its own log, origin and saved checkpoint, the signed statement that commits to every entry so far. Verification state is therefore kept per child, even when the same parent-organization key reads every enrolled child. `axt-verify` treats a state file that belongs to another origin as a configuration error, status `2`. The fix is five separate verifications, each with its own `--org` and its own `--state` file.